**Q: We've spent an hour diffing JSON. The body validates, but Mythos 5.2 returns 400 with something about retention. What are we missing?**

Look at your account configuration, because the payload may be fine. Fable 5/5.1/5.2 and Mythos 5/5.1/5.2 require 30-day data retention. If the organization or workspace is set to zero data retention (ZDR), or to any period under 30 days, the Claude API rejects all requests to these models with `400 invalid_request_error`:

```
In order to access this model, your organization or workspace must have data retention enabled.
```

No edit to the request body clears this error. ZDR with these models is possible only when Anthropic has expressly authorized it. Check the retention setting at both organization and workspace level before debugging further.